No error came back after the upload, so an engineer at a recruiting software company marked the investigation done. Later, she spotted a typo in a field name and wondered whether fixing it was still possible.

In Enterprise Frontier Safeguards (beta), silence proves nothing. Anthropic doesn't tell you when the response file for a Safety Case (its request to investigate messages) is invalid. The team has to check the file against the validity rules, such as the right path, the required fields, and no unknown fields.

Her typo made the file invalid, so it hasn't counted and she can replace it. Anthropic counts the first valid response that it reads, and the response can't be changed after that. Anthropic checks on a schedule, so if the Safety Case's `status.type` is still `open` a day after writing, recheck the file and replace it.